An application built on the Claude API may need to read a refused response, hand the request over to another model, and work out whether a retry can redeem a credit token. Claude Platform has names for these concerns: refusals, fallback, and fallback credit. All three come with documented fields, rules, and limits, which are collected in the Refusals and fallback reference. What refusals and fallback are, and how to handle them, is explained separately under Refusals and fallback.